# Worked example: accounting for tokens in a tool-calling agent

Suppose a Python agent on the Claude API answers correctly but consumes many tokens. The Claude Cookbook tutorial on Programmatic Tool Calling (PTC) from November 24, 2025 offers a case to reason through.

**The baseline.** With traditional tool calling on `claude-sonnet-4-6`, an agent queried a mock team expense API and named the three engineers who exceeded the $5,000 travel budget. The run recorded 110,473 total tokens over 4 API calls and lasted 35.38 seconds.

**The explanation.** Traditional calling routes each tool result through the context window. The model therefore read potentially 100+ expense records per employee, receipt URLs, approval chains and merchant information included, when the goal was to sum totals and check them against budgets.

**Measuring a PTC run.** Under PTC, a beta feature, Claude writes code that calls the tools from the code execution environment. The tutorial's PTC loop adds input and output tokens after every response and then branches on the stop reason:

```python
total_tokens += response.usage.input_tokens + response.usage.output_tokens

if response.stop_reason == "end_turn":
    final_response = next(
        (block.text for block in response.content if isinstance(block, BetaTextBlock)),
        None,
    )

if response.stop_reason == "tool_use":
    messages.append({"role": "assistant", "content": response.content})
    for block in response.content:
        if isinstance(block, BetaToolUseBlock):
            caller_type = block.caller["type"]
```

On `"end_turn"` the first text block becomes the answer that the function returns. On `"tool_use"` the assistant turn is saved to `messages` first, and the tool calls are handled afterward.

**Reading the trace.** The `caller` field on each `tool_use` block identifies where the call originated. A type of `direct` marks an invocation by the model, while `code_execution_20250825` marks a programmatic one, so logging it shows which calls took the PTC route.